**Fixing unruly labels from a Claude ticket router**

These entries apply to a Claude API prompt that assigns each support ticket an intent, the label for what the customer wants.

**The reply uses a label that your queues don't have.** Check whether the prompt spells out the valid choices. Anthropic's example prompt encloses them in `<intents>` tags and names three: `Support, Feedback, Complaint`, `Order Tracking`, and `Refund/Exchange`.

**A ticket comes back with two labels.** Suppose a customer asks where a parcel is and mentions possibly returning it. The prompt needs a rule for such cases. The example states that a request may have only one intent and that Claude should include the most applicable one.

**Extra text surrounds the answer, or the parts are out of order.** State the format directly: first a one-sentence summary inside `<summary>` tags, then the label inside `<intent>` tags, and only those two items. A correct reply has this shape:

```
<summary>The user asks where their parcel is.</summary>
<intent>Order Tracking</intent>
```

**The format varies from ticket to ticket.** Add a few sample requests, each followed by its expected summary and intent. This is few-shot prompting. Demonstrating the output this way makes results more accurate and more consistent.

**The prompt is sound, but the problem is hard.** Consider the model. If the router runs on Claude Haiku 5.5 (`claude-haiku-5-5`) and the task involves a large volume of intent categories, complex reasoning, or deep subject matter expertise, you may opt for the larger Claude Sonnet model.